`servers/documents/test/schema.test.ts` is the test in the anthropics/healthcare plugin that guards the documents server's tool schemas against draft-07 JSON Schema output. The contracts `verify` skill says to run `bun test` after touching any tool's inputSchema. A change to agent tool lists calls for a further step, spawning a real agent:

```
claude --plugin-dir <plugin> -p "spawn subagent_type 'healthcare:documents-reader-cli' …" --allowedTools Agent
```